`connect()` and `postMessage()` are the Zoom Apps SDK calls that sync the main client instance and the meeting instance of a Zoom App. In the partner-built Zoom plugin from Anthropic's knowledge-work-plugins repository, both instances call `connect()` and listen for `onConnect`. Data is sent with `postMessage()` and received by an `onMessage` listener that parses `event.payload` as JSON.

```javascript
await zoomSdk.connect();

zoomSdk.addEventListener('onConnect', (event) => {
  console.log('Connected to other instance');
});

await zoomSdk.postMessage({ type: 'settings', data: mySettings });

zoomSdk.addEventListener('onMessage', (event) => {
  const { type, data } = JSON.parse(event.payload);
  if (type === 'settings') {
    applySettings(data);
  }
});
```